A federation profile for the `ant` CLI caches the Claude access token between commands, which makes it the right choice for a Workload Identity Federation workload that runs more than one `ant` command. Flags and environment variables cause every command to exchange the identity token again. By default, Anthropic accepts an identity token that has a `jti` claim only once, and GitHub Actions tokens carry that claim, so a second command presenting the same token is rejected.